To avoid pasting anything by hand, a developer of a board-game rules assistant sketches a deploy step: ask Anthropic for the team's existing key at build time, read the secret from the reply, and inject it into the app server.

The plan fails at the reading step. The Admin API, which organization admins use to automate key management, offers List API Keys and Retrieve API Key, but neither one hands back a secret. They return a partly hidden hint and nothing that could authenticate a Claude API request.

A usable Developer API key, the secret sent with each call to Claude, comes from creating one on the API keys page of the Claude Console (`platform.claude.com/keys/api-keys`). She creates the key there and stores it in a secrets manager. Her deploy step can then load it from that store into `ANTHROPIC_API_KEY`, the environment variable that the SDK and the CLI read.